On most small websites, the first repair after an audit is letting in crawlers that were disallowed by accident, and the second is fixing content that renders only in JavaScript. Correcting wrong or contradictory facts comes third, adding schema.org structured data fourth and publishing llms.txt fifth. Sixth is claiming and completing business listings, seventh is fixing titles and meta descriptions, and rewriting thin or unanswering content comes last. That eight-step sequence is offered as the usual order by the seo-ai-visibility audit checklist in Anthropic's Small Business plugin.